`inputSchema` describes the input of a tool in a Model Context Protocol (MCP) `tools/list` response, protocol version `2026-07-28`. It is a JSON Schema of type `object` with `properties` and a `required` list. The sample tool `weather_current` requires the string `location` and accepts an optional string `units`, which is limited to three values and defaults to `metric`.

```json
{
  "inputSchema": {
    "type": "object",
    "properties": {
      "location": {
        "type": "string",
        "description": "City name, address, or coordinates (latitude,longitude)"
      },
      "units": {
        "type": "string",
        "enum": ["metric", "imperial", "kelvin"],
        "description": "Temperature units to use in response",
        "default": "metric"
      }
    },
    "required": ["location"]
  }
}
```